To shave latency, a developer of a pet-boarding booking system returns the access token right after the signature verifies and runs the remaining validation in a background job.

Workload authorization grants in Claude Managed Agents (beta, by request) require the opposite order. The authorization server runs every check on the grant JWT before issuing a token:

1. `iss` exactly matches a stored customer issuer.
2. The signature verifies with the key for `kid`, and `alg` matches that key.
3. `typ` is `oauth-wag+jwt`.
4. `aud` is exactly the server's issuer.
5. The current time lies between `nbf` and `exp`.
6. `resource` names an MCP server the customer may use.
7. `aud_tenant`, if used, is present and belongs to that customer.
8. The customer's policy permits this agent.
9. The caller is allowed the requested or default scope.
10. The `jti` has not been accepted before.